A 98% token saving is quoted in an October 14, 2025 Claude Cookbook tutorial, and it carries a limit: it describes the initial context, not a request in which the full instructions end up loading. The example is a formatted Excel file made through the Claude API. Describing every Excel feature in the prompt is estimated at around 8,000 tokens. The cheaper route begins with just a name and description and adds roughly 5,000 tokens upon invocation. That route is the Excel skill, part of the beta Skills feature.